**Q: If I move my C# agent to server-side compaction, do I lose the Claude SDK's tool runner and have to write the loop myself?**

You keep the tool runner. Server-side compaction at a token threshold, which Anthropic's servers handle, works together with it. Add the `compact_20260112` edit to the request's `context_management` parameter and the runner continues to drive your tools.

This is the route to take because the C# runner has no support for `compaction_control`, the option that turns on client-side compaction inside the SDK. The same arrangement applies to the Go, Java and PHP SDKs, and to Python, whose tool runner lacks `compaction_control` in v1.0 and later. In all five languages, the pairing is the tool runner plus `compact_20260112` in `context_management`.